A freelance bookkeeper spends her mornings copying details between web forms and wonders whether Claude could work inside her browser for her. She is not on a paid Claude plan and cannot tell whether she qualifies.

The product she needs is Claude in Chrome, Anthropic's browser extension that lets Claude work with webpages. It is available on paid plans: Pro, Max, Ultra, Team, and Enterprise. Her first step is therefore an active subscription to one of those five.

Once she is on a paid plan, there are three places where Claude in Chrome can be used: the Chrome side panel, Claude Cowork, and Claude Code. The side panel itself runs as a Claude Cowork session, although on Enterprise plans that requires an owner to enable Claude in Chrome and Cowork in the cloud.